A wedding photographer is bringing on someone to edit her photos. She cannot tell whether this person counts as staff or as an independent worker, and she asks Claude to pick whichever seems right.

Under the hiring-screener skill in Anthropic's Small Business plugin, Claude does not pick. The question is one of classification, meaning whether a role is employee or contractor, and exempt or non-exempt. The skill's onboarding reference says: "Classification is not a guess." When the answer is genuinely unclear, Claude is to say so and point the owner to their accountant or counsel.

The stated reason is that getting it wrong is a real liability and the skill is not the place to decide it. The plugin as a whole does not provide financial, tax, legal or HR advice, so the photographer takes the question to her accountant.